**Our team's workflow isn't covered by any existing Claude Cowork plugin. Can we make one, and what does it physically consist of?**

You can build your own when a workflow doesn't exist as a plugin yet. A Claude Cowork plugin is a folder, and it can hold four kinds of content. Skill files are Markdown documents containing instructions. Slash commands are typed commands that begin with a slash. Subagents handle specialized tasks that need their own context and tool permissions. Finally, a manifest lists any MCP servers the plugin depends on, MCP being how Claude Cowork connects to outside apps.